# Config review: a model list that mixes regions

The goal of this change to a Claude Desktop on third-party (3P) deployment on Amazon Bedrock is to keep all work on `eu.anthropic.` models. The proposed `inferenceModels`, the list that fills the model picker, reads:

```json
{
  "inferenceModels": [
    "us.anthropic.claude-sonnet-5",
    "eu.anthropic.claude-opus-5"
  ]
}
```

**Comment 1: the list doesn't match the goal.** The first entry is the default model, so new work starts on a `us.anthropic.` ID. Automatic switching, in Claude Desktop 20.10192.0 or later, adds a second path out of the region.

**Comment 2: overload is the safe case.** When a model is overloaded, scheduled task runs and the work of projects that have a project chat can move to another model, but only to an ID with the same region or route parts. Work on `eu.anthropic.claude-opus-5` would need another `eu.anthropic.` entry, so it can't move to the `us.anthropic.` one.

**Comment 3: removal is not safe.** Suppose the Claude Opus 5 entry is later deleted. No other Opus model is listed to replace it, so the work continues on the default model wherever that runs, which here is `us.anthropic.claude-sonnet-5`.

**Comment 4: a `global.anthropic.` ID wouldn't help.** Work on such a model may continue on any listed ID, after an overload as well as after removal. On Amazon Bedrock, AWS can also process requests for a `global.` ID in any Region.

**Requested change.** List only IDs for the one region. Replace the first entry with an ID that has the `eu.` prefix, written exactly as the provider expects it.